An operations engineer is setting up a laptop for a new accountant who will be adding the company's wallets to Tres Finance from Claude Code. He has the TRES Finance plugin in place and wants to know whether anything else must be connected before the accountant starts.

One connection is required. The plugin's tres-wallets-upload skill declares it in its front matter:

```
compatibility: "Requires TRES Finance MCP connected (https://ai.tres.finance/mcp)"
```

The skill relies on that MCP connection for its API calls. It fetches the valid platform names live from the TRES MCP schema, and it creates the wallets in a batch through the TRES MCP API. The engineer therefore needs the TRES Finance MCP server at https://ai.tres.finance/mcp connected before the accountant asks Claude to onboard anything.